Remote Control is a feature used from the Claude mobile app. It sends tasks from a user's phone to the Claude Code CLI, the command-line interface of Claude Code. With it, a user can kick off a coding task from the phone and access their local dev environment or files.